For Claude Enterprise organizations, the `role` parameter of Create Invite accepts two values, `user` and `managed`. Create Invite is the beta Claude API endpoint `POST /v1/organizations/invites`, which invites a person to the organization by email. An invite with the `managed` role has an extra requirement: it needs the `write:rbac_groups` scope in addition to `write:members`.

```json
{
  "email": "user@example.com",
  "role": "managed"
}
```